SEP-990, the Model Context Protocol (MCP) proposal created on 2025-06-04, begins its flow by logging the user in to the MCP client through the enterprise identity provider (IdP). The client redirects the browser to the IdP, where the user logs in. An IdP authorization code travels back through the browser to the client. The client then sends the IdP a token request containing that code, receives an ID Token and stores it. This is the design as accepted; the current MCP specification holds the authoritative requirements.